Diego has just inherited a startup's cloud setup. A rule that lets the CI system trade its identity token for Anthropic access already exists and works, but it is not in any Terraform configuration. He wants to manage it as code without creating a second one.

The Anthropic Terraform provider, which is in public beta, supports importing an existing federation rule, the authorization rule that binds an external OIDC identity to Anthropic, into an `anthropic_federation_rule` resource. The `terraform import` command takes the resource address and the rule's ID:

```shell
terraform import anthropic_federation_rule.example_federation_rule '<federation_rule_id>'
```

Here `example_federation_rule` is the resource's name in the configuration, and `<federation_rule_id>` is a placeholder that Diego replaces with the rule's actual ID. Importing also avoids a naming conflict: rule names are unique within an organization, and a duplicate name returns 409.